Fenced `html`, `svg` and `json` code blocks get special handling in the full report viewer used by `/claude-api hillclimb`, the eval-improvement loop for Claude apps. When such a block appears in an assistant turn's `content`, the viewer adds a "> Render" toggle to it automatically, and the eval runner writes nothing extra. One exception applies: if the same turn has `attachments`, the toggle is suppressed for the fenced blocks in that turn's text. The lite report offers no such rendering at all.